**Q: I'm filling in the federation rule for the Claude Security action. I assume the default for Allowed events is fine, and I can leave Repository blank to cover all our repos with one rule?**

Both choices are wrong for the Claude Security Plugin's GitHub Action. The default for **Allowed events** is **Only push**, which refuses pull requests, so set it to **Any event**. Never leave **Repository** blank, because a blank matches every repository of the owner. Make one workload identity federation rule for each repository in the Claude Console, and enter the repository name alone. Put the owner in **GitHub organization** and its numeric `<owner-id>` in **Organization numeric ID**. The field that should stay empty is **Branch / ref**.